**When the stakeholder wants a report instead of slides**

Suppose working Python code already generates PowerPoint decks through the Claude Messages API, and a written report is now preferred. The code execution entry in `tools` is left in place, because Agent Skills require it. The user message is rewritten to describe the report, and the Skill identifier changes from `pptx` to the Word Skill:

```python
container={
    "skills": [{"type": "anthropic", "skill_id": "docx", "version": "latest"}]
},
```

The field being edited is `skill_id`, where `xlsx` would yield a spreadsheet and `pdf` a PDF.